**Q: Won't Claude Fable 5.1 get nagged by a pile of identical instructions if I resend the batching reminder on every loop pass?**

Not when the reminder is a turn-scoped system message, meaning a `role: "system"` entry in `messages` with `clear_at: "next_user_message"` (beta, header `mid-conversation-system-clear-at-2026-08-21`). The Claude API clears such an entry as soon as a later user message exists. Every round of tool results is a user message, so each round clears the copies before it, and the model reads just the newest one.

That clearing is also why the batching nudge, the sentence asking for all independent tool calls in one response, has to be added again. Append a new copy after the tool-results message each time results go back.